**What remains on a Mac after trashing Claude Science**

Trashing the closed Claude Science desktop app leaves items behind on macOS. Data stays in `~/.claude-science`, to be deleted only after adding your work at claude.ai/move-claude-science. A Mac where the app used its own window also has `~/Library/Application Support/Claude Science`, holding that window's settings and stored data. Quit beforehand with Control-click and **Quit** in the Dock, plus `claude-science stop` if `claude-science serve` launched it; the app is in **Applications** or your home folder's Applications folder. The leftover Terminal command is removed with `rm ~/.local/bin/claude-science`.